An architecture firm's drawing-review assistant is getting a second workspace, and its developer wants to reuse the existing encryption key. The key policy names the allowed workspaces, yet the new one has no identifiers to add.

For customer-managed encryption keys (CMEK) on Claude Platform on AWS, when the policy lists workspaces, follow this order:

1. Create the workspace without the key if it doesn't exist. It gets its compartment ID and ARN at creation.
2. Edit the key policy, adding the workspace to each list present: the compartment ID in the `StringEquals` entry, the ARN in each `aws:SourceArn` array. Keep workspaces already attached.
3. Attach the key on the Claude Console's Data retention page.

The ARN uses the workspace ID starting with `wrkspc_`, which differs from the compartment ID:

```text
arn:aws:aws-external-anthropic:<REGION>:<AWS_ACCOUNT_ID>:workspace/<WORKSPACE_ID>
```